**What an admin key cannot change on a member's plugin**

An Enterprise Admin API key can delete a member's plugin through the Plugins API for Claude Enterprise. For a member's plugin or personal marketplace, though, it cannot upload, change the served version (the version members are served), or set the default. Those attempts return `403`, the status also used for a key that lacks the scope an endpoint requires. Sending no `x-api-key` header, or a key that the API does not recognize, is a different failure and returns `401`.